`BotDelegate.h`, the header in the Zoom plugin's session-join example for the Zoom Video SDK on Linux (anthropics/knowledge-work-plugins), opens with five includes. Three are SDK headers and two are standard headers, `<stdio.h>` and `<atomic>`. After the includes, and ahead of the class declaration, it places the macro `USING_ZOOM_VIDEO_SDK_NAMESPACE`.

```cpp
#include "zoom_video_sdk_api.h"
#include "zoom_video_sdk_interface.h"
#include "zoom_video_sdk_delegate_interface.h"
#include <stdio.h>
#include <atomic>

USING_ZOOM_VIDEO_SDK_NAMESPACE
```